**How do I make my own skill for the Claude Agent SDK, and how does Claude know when to use it?**

A skill is a specialized capability that Claude invokes when relevant, and you create it as files on disk. The SDK has no programmatic API for registering skills. Make a directory that contains a `SKILL.md` file with YAML frontmatter followed by Markdown content:

```text
.claude/skills/security-check/
└── SKILL.md
```

```markdown
---
name: security-check
description: Run a security vulnerability scan
---

Analyze the codebase for security vulnerabilities including:
- SQL injection risks
- XSS vulnerabilities
```

The `description` field in the frontmatter determines when Claude invokes the skill: Claude uses it when a request matches that description. You can also dispatch this skill directly by sending `/security-check` as the prompt.